**Q: First time running a big job on Claude's Message Batches API. What habits will save me grief?**

Before submitting thousands of requests, do a dry run: send one request of the same shape through the regular Messages API, which helps you catch validation errors early.

If the dataset is very large, consider dividing it across several batches, which are easier to manage than one enormous submission. Once a batch is running, check its processing status regularly. Build retry logic too, so that requests that fail can be sent again. Finally, give each request a meaningful `custom_id`, the identifier that links a result to its request, since results can arrive in any order.